A `DocumentBlockParam` built with `.fileSource(meta.id())` attaches an uploaded PDF to a Claude API message in the Claude Java SDK. Here `meta` is the `FileMetadata` that `client.files().upload(...)` returned from the Claude Files API, a call made with no beta header on SDK 2.56.0 or later. One condition applies to the reference: if the file has expired, a message that references it fails.

```java
FileMetadata meta = client.files().upload(
    FileUploadParams.builder()
        .file(Paths.get("/path/to/doc.pdf"))
        .build());

DocumentBlockParam doc = DocumentBlockParam.builder()
    .fileSource(meta.id())
    .build();
```